Full access to the computer requires an admin's action on Claude Team and Claude Enterprise plans, and it stays off until an admin enables it. This holds on Team plans too, where installing artifacts as apps is on by default for organizations other than those that start with it off. The rule applies to Claude artifacts installed as desktop apps through the beta "Install as app" option, which Anthropic announced in its changelog on November 24, 2026.